**A score in my hillclimb eval report is greyed out and labeled "within noise". What triggers that?**

The trigger is the `significant` field of a `SplitScore`, the object that carries a score in the hillclimb state schema (v2). `significant` is a boolean measured against the baseline. When it is `false`, `report.html` greys the score out and adds the "within noise" badge. Only `score`, a number, is required in a `SplitScore`. The other four fields are optional: `ci_lo` and `ci_hi` (confidence interval bounds), `n` and `significant`. The illustrative object below would get the badge.

```json
{"score": 0.71, "ci_lo": 0.62, "ci_hi": 0.8, "n": 100, "significant": false}
```